The recency check in the Common Room plugin's call-prep skill runs after the Common Room research and looks for anything newer than that data. Common Room drives the prep, and web search only adds recency. For the company, Claude searches `"[company name]" news` over the last 14 days for funding, launches, leadership changes, layoffs and partnerships. For attendees, it searches `"[full name]" "[company name]"` for recent articles, posts, talks or podcasts. A significant item, such as a new round or a major hire, goes in Signal Highlights; the rest is mentioned briefly.